To tie a log line written from HTTP headers to one written from the parsed body, use the value the two have in common. In Inference hooks (Claude Enterprise only), each frame posted to your AI security server has an opaque correlation identifier in the body field `request_id`, and the `webhook-id` header repeats it. Don't expect that header, or the other `webhook-*` signature headers, until your organization has a signing secret.